**False "host removed" alerts from long Claude Tag domain entries**

*My script diffs `hosts` between rule events and alerts on removals. For our biggest entry it fires even though nobody removed anything. Ideas?*

Check whether the list was cut. Claude Tag rule events in the Activity Feed (`ccr_agent_proxy_rule_created` and `ccr_agent_proxy_rule_updated`) set `hosts_truncated` to `true` when a long `hosts` list was shortened, and `ports_truncated` to `true` when a long `ports` list was. With either flag set, the matching list is incomplete, so a host or port missing from it may still be on the domain entry. Have the script test both flags on both events before it reports a removal.

Separately, `hosts` is empty if your organization uses a customer-managed encryption key or couldn't be checked for one. The Claude Tag API is a Claude Enterprise-only beta.